**Q: I'm writing an MCP client UI. When a tool has no `title`, I just show `name`, same as for everything else. A teammate flagged that in review, and I can't see why.**

Your teammate is right, because tools have an extra step. In the Model Context Protocol (MCP) 2026-07-28 schema, the general rule is to fall back from `title` straight to `name`, but `Tool` is the exception. Its display name is chosen in this order:

1. `title`
2. `annotations.title`
3. `name`

When `title` is missing and `annotations.title` is present, the annotation wins over `name`. For the tool below, your client should show "Resource Finder", not `find_resource`:

```json
{
  "name": "find_resource",
  "annotations": { "title": "Resource Finder" },
  "inputSchema": { "type": "object" }
}
```

Fall back to `name` only when both titles are absent.